A dental-supply wholesaler enters orders into an old desktop inventory program that has no programmatic interface. A developer wants Claude to look at the screen and work the mouse and keyboard.

The computer use tool fits: Claude receives screenshots of a desktop and acts on it. The Claude Python and TypeScript SDKs provide a beta class for it, `BetaAbstractComputerToolset20260801`. In Python the import is:

```python
from anthropic.tools.computer import BetaAbstractComputerToolset20260801
```

The code that operates the desktop is called a driver. It subclasses this class and defines one method per tool, for example `screenshot` or `left_click`.

He has two starting points. A partner's driver is the first to try. To write his own, he can study the minimal example in the `computer-toolset` directory of the claude-quickstarts repository. It comes in Python and TypeScript and controls a desktop over VNC, but it isn't production code.